Frequency, as defined in the diagnostics reference of the ad-manager skill in Anthropic's Small Business plugin, is the number of times the average person saw an ad. The reference says frequency above 3-4 in a month means the audience is exhausted. In its worked example for Okonkwo Mechanical, covering 30 days of paid social, the Emergency Repair campaign has a frequency of 4.6, which is read as an audience that is used up and not as a wrong offer.